# Briefing: when a legal-clinic draft reaches the edge of its setup

The draft skill in the legal-clinic plugin (Anthropic's claude-for-legal repository) writes first drafts of law school clinic documents within limits fixed by the clinic's configuration. Two situations fall outside those limits, and in both the skill points the student to a supervisor.

**The document has no template.** The skill's common set is organized by practice area. Family law has the protective order petition, custody declaration, motion to modify and financial affidavit. Consumer law has the debt validation letter, FDCPA demand letter, answer to collection complaint and motion to vacate default. General litigation has a motion template, notice of appearance and certificate of service, and immigration and housing have their own lists. When a student asks for something the clinic's templates do not include, Claude is told to say so. It may offer a draft from general principles, heavily flagged because it has not been tuned for the practice area or jurisdiction, and it suggests that asking the professor about an existing template is the better course.

**The matter is in another court or state.** Every draft assumes the state, court and local rules recorded in the clinic's CLAUDE.md configuration file. According to the skill, five things vary materially across jurisdictions and even among courts within a single state: caption format, service requirements, page limits, filing windows and substantive rules. A student whose matter sits in a different court or a different state should confirm with the supervisor before relying on any format, deadline or argument in the draft.